**What instructions does Austin Lau actually give Claude for his search traffic report?**

Austin Lau, growth marketing lead at Anthropic, described this in his June 3, 2026 article "Best practices for getting started with Claude Cowork." Claude Cowork, the workspace in the Claude desktop app for delegating tasks, is connected to his Google Search Console. He gives Claude context on what to focus on: compare the last seven days with the prior seven, filter to specific countries only, flag anything that moved meaningfully, and write up the report in the template he wants. The report is not the last word. Once it comes back, he can tweak anything in it or ask Claude follow-up questions.